Three events sit under a heading that nobody reads in the weekly output of a golf tee-time app's Access Transparency check. The job succeeded, so the developer is inclined to ignore them.

They deserve a look. `axt-verify`, Anthropic's verifier for the transparency log (beta), marks an event Not logged when it was served without `transparency_log_leaf_index`, its index in the log. Such events are reported but never fail the run, so exit status `0` says nothing about them.

An event lacks the index legitimately in two cases only: while the organization is not enrolled in Access Transparency, or when it was recorded before the organization's log was created. One dated after log creation and inside an enrolled period is not expected. Review the not-logged list in the run's summary or the `--json` output for such dates.